A code-migration tool asks Claude to rewrite a very large module. The developer's logic allows exactly one follow-up request after a cutoff, and for the biggest modules that follow-up also stops short.

Resumable Messages, the Claude API beta enabled by the `resumption-2026-10-08` header, allows for this. A resuming request can pause too, and a turn can take several of them when the output is large compared to `max_tokens` or the server timeout. The single retry should become a loop:

1. Read the resumption token from the paused response's `stop_details.resumption`.
2. Add that response's new complete blocks to those already collected for the assistant turn.
3. Send the request again with the new token in `resumption`.
4. Repeat until `stop_reason` is `end_turn`, which means the turn is finished.

The loop should also handle a response that comes without a token.